**Design memo: keeping a data analysis assistant responsive on Claude Managed Agents**

*Problem.* Analysts chat with an agent that runs long queries. There are two kinds of waiting that we want to shorten: waiting for a reply to appear, and waiting for a slow tool call to end before the agent answers anything else.

*Waiting for text.* We will consume event deltas. They arrive on the session event stream as live previews of the agent's response text, available while the model is still generating it. The chat window can therefore show a reply in progress.

*Waiting for tools.* We will use async tools in Claude Managed Agents. With them, the agent keeps working and responds to messages while its tool calls run. An analyst who has started a large query can ask a follow-up question about a different table in the meantime.

*Iterating on behavior.* The assistant is defined by an agent configuration: its model, system prompt, tools, MCP servers and skills. Configurations are reusable and versioned, which suits our plan to revise the system prompt as analysts give feedback. Teammates who prefer a visual interface can create, configure and test agents in the Console agent builder, found in the Claude Console.

*Checking results.* When an analyst reports an odd answer, we will open the session viewer in the Claude Console to see what the agent did. The per-session usage totals show what that session used, and we will compare them across configuration versions.